A technical writer keeps finding that the reference pages she maintains describe behavior the company's APIs no longer have, and she wants to explain to her manager why this keeps happening. Anthropic's case study on Postman gives the problem a name: drift. It describes the lifecycle of building, testing, documenting, and maintaining APIs as manual and fragmented.

A developer working with an API endpoint typically needs to write tests, generate documentation, update the OpenAPI spec, and keep everything in sync with Git. Each of these is a separate task, and a change upstream can ripple through the rest. At enterprise scale, across thousands of endpoints, the manual workflow produces drift, in which documentation falls out of date, tests don't match, and standards get applied inconsistently.